**Is it the model or the code around it?**

Customers of a used-car marketplace chat with a buying assistant built on the Claude API. In tests it scores poorly on budget questions, and the team starts pricing a model upgrade. Then someone notices that the prompt template omits the first message, where the buyer states a price limit.

A low eval score can come from the scaffold, the tools, loops and templates surrounding the model. From outside, four scaffold limits look like capability gaps: a missing tool, a tight step budget, a retry policy that gives up early, and a template that drops context.

Where practical, attribute the result by changing one layer at a time. Hold the model fixed and vary the scaffold, here by repairing the template, or hold the scaffold fixed and vary the model. The change that moves the score shows which layer is responsible.